A flat schema with four fields, such as `name`, `email`, `plan_interest` and `demo_requested`, doesn't show a Java developer how to express nesting for Claude's structured outputs (schema-conforming JSON replies). For a raw schema that is nested and also uses arrays and descriptions, the Claude Java SDK offers a fuller sample. Open the `anthropics/anthropic-sdk-java` repository, go to `anthropic-java-example/src/main/java/com/anthropic/example/`, and read `StructuredOutputsRawExample.java`.